**Q: Where should I avoid putting secrets when I run the Claude Security scan in CI? I want a checklist before we roll it out.**

The Claude Security GitHub Action names three places that must hold no credential. The first is the checkout, meaning the repository files on the runner. The second is `claude_args`, the input that adds arguments for Claude Code. The third is `model_base_url`, the https URL of a model gateway. A gateway's key has its own input, `model_auth_token`, filled from a secret:

```yaml
          model_base_url: https://{your-gateway}
          model_auth_token: ${{ secrets.MODEL_GATEWAY_KEY }}
```

Variable names matter too. Keep no other secret in a variable whose name begins with `CLAUDE_` or `LC_`, so check the job's environment for those two prefixes before rollout.